To keep track of background work that an agent started in Claude Managed Agents, follow it from your client. An agent whose multiagent type is `multiagent_20261001` has dynamic workflows (beta) unless its definition turns them off, and it can begin this work without being asked: it writes a script that launches many agents, which a self-hosted server executes in the background. The thing your client follows is the workflow run, through its states and its events.